Metrics, entities, business rules, terminology and source systems can be linked into a single structure that sits over a company's data and knowledge. A living "Context Graph" is the name that one Claude marketplace listing gives to such a structure, and it serves as a governed context layer for people and their AI agents. The listing that makes this claim belongs to the Jedify plugin for Claude.